# Troubleshooting: a model keeps sending the same bad argument to an MCP tool

**Symptom.** A Model Context Protocol (MCP) server offers a `book_flight` tool. A language model calls it through `tools/call` with a `departureDate` that has already passed, the call fails, and the next attempt carries another past date.

**Likely cause.** Look at the JSON-RPC response that the server sent. If it has this shape, the server reported the bad argument as a Protocol Error, which is a standard JSON-RPC error:

```typescript
error: {
  code: -32602,
  message: "Invalid params"
}
```

MCP proposal SEP-1303 (created 2025-08-05, status Final) presents this response as the behavior to move away from. The MCP client catches a Protocol Error at the application level, so the reason for the rejection never enters the model's context window. In the proposal's flight-booking scenario the model then retries blindly, and the loop goes on until the task fails.

**Fix.** Return a JSON-RPC `result` in place of the `error`, put the validation message in `content`, and flag the failure with `isError`. This form is called a Tool Execution Error:

```typescript
"result": {
  "content": [
    {
      "type": "text",
      "text": "Dates must be in the future. Current date is 08/08/2025"
    }
  ],
  "isError": true
}
```

**Effect on clients.** SEP-1303 says that a server which makes this switch gives models better self-recovery and still works with all existing clients.

**Caveat.** SEP-1303 is kept as a historical record of the design as accepted, and later protocol changes are not reflected in it. The current MCP specification and its changelog hold the authoritative requirements.